**Q: I've got several blocked-site prompts stacked up in Claude Code. Is there a quick key to say no and move on?**

Press `ctrl+x d`. Claude Code 2.1.353 (December 18, 2026) added that shortcut, and it does two things in one step: it denies the blocked site or command that you're being asked about, and it goes on to the next prompt. It covers blocked commands as well as blocked sites. Since the shortcut denies the request, use it only on the prompts that you mean to refuse. It needs version 2.1.353 or later, and `claude --version` shows which one you have installed.